**Apart from logins and logouts, what else shows up with no organization in the Compliance API Activity Feed? I'm writing test fixtures.**

Eight more types are account-level, meaning they belong to a member's account and have `organization_id` set to `null`:

- Account deletion: `account_deleted`
- Trusted devices: `trusted_device_enrolled`, `trusted_device_credential_rotated`, `trusted_device_revoked`
- Step-up verification: `step_up_authentication_succeeded`, `step_up_authentication_failed`, `step_up_credential_enrolled`
- Personal settings: `claude_user_settings_updated`

They sit alongside email-link sign-ins, social sign-ins, and sign-outs. Give `claude_user_settings_updated` two fixtures, because some of these activities do have an `organization_id`. Those belong to that organization, and the account-level rules (verified domains only, parent organization key only) do not apply to them.